**"Shared with a workspace Claude hasn't been added to"**

One Claude Tag refusal in Slack reads: "This channel is shared with a workspace Claude hasn't been added to, so Claude can't check the channel for guests and can't respond here. A Slack org admin can add Claude to that workspace." It appears when the channel is shared with a workspace in your Enterprise Grid where the Claude app isn't installed. Have a Slack org admin add the Claude app to that workspace. The membership check can run once every workspace sharing the channel has the app.